A member who isn't an Owner can still change how many days Claude Tag's Slack sessions may sit inactive before deletion, provided their custom role has **Privacy** at **Can manage**. With **Privacy** at **Can view**, the member can only read the period that's been saved. Owners can set the value as well. The value in question is the **Retention period for Claude Tag sessions**, which requires the Enterprise plan.